A developmental geneticist has whole-dataset trajectory plots but cares about four particular genes and how each one changes as cells mature. The veloVI reference in the scvi-tools skill of Anthropic's bio-research plugin (knowledge-work-plugins repository) includes gene-level RNA velocity analysis with two kinds of plot. Here `scv` is scvelo and `sc` is scanpy.

Velocity phase portraits for chosen genes come from `scv.pl.velocity`:

```python
genes = ["SOX2", "PAX6", "DCX", "NEUROD1"]

scv.pl.velocity(
    adata,
    var_names=genes,
    vkey="veloVI_velocity",
    colorbar=True
)
```

Gene dynamics are shown by plotting each gene's expression against latent time, the pseudotime derived from velocity, colored by cell type:

```python
for gene in genes:
    fig, ax = plt.subplots(figsize=(6, 4))

    sc.pl.scatter(
        adata,
        x="veloVI_latent_time",
        y=gene,
        color="cell_type",
        ax=ax,
        show=False
    )
```

He gets one scatter plot per gene, with `veloVI_latent_time` on the horizontal axis.